A single bad draft can be enough to make a small business owner give up on a tool that writes outreach email for them. Anthropic collected the mistakes that cause this into one list, where every mistake comes with the reason it matters and a paired bad and good example of handling it. That list is the gotchas reference file of the outreach-composer skill, which ships in the Small Business plugin kept in the anthropics/knowledge-work-plugins repository on GitHub.